Plant staff reading the morning dashboard in Anthropic's Claude for Manufacturing plugin can see which items await an approval, because every item is labelled a decision, an investigation or an observation. A decision is the kind waiting on approval, and when none exists the page prints "No decisions waiting today". Alongside the label, each item carries four details: issue, impact, next step and owner role. The morning-plant-pulse skill puts this list under "Today's actions" on its Operations Command Center.